A finance manager at a trial sponsor is estimating travel costs and needs to know how often staff will visit each hospital taking part in a study. The protocol is being drafted with the clinical-trial-protocol skill from Anthropic's anthropics/life-sciences GitHub repository, whose monitoring schedule in Section 10.7 gives her the structure.

Two visits are fixed by events. A site initiation visit happens before the first participant is enrolled, and a close-out visit happens after the last participant completes the study. Between them come periodic monitoring visits, with a frequency based on risk and enrollment rate.

The skill gives a range for each risk level. High-risk studies are visited monthly or quarterly, moderate-risk studies quarterly or semi-annually, and low-risk studies semi-annually or annually. If her study is moderate-risk, she budgets two to four periodic visits a year, plus the initiation and close-out visits.